**Q: One web search plus one call to my own `get_weather` function. How many model requests should I expect in the trace, and in what order?**

Take an example OpenTelemetry trace from the Messages tool runner, the Anthropic SDK helper that runs your tools and returns results to Claude. It has three model requests spread over two API requests.

The first `anthropic.messages.create` server span contains, in order, an `anthropic.model_request`, then `anthropic.tool_use web_search` (the Claude API runs that search itself), then a second `anthropic.model_request`. In that second one the model asks for the custom `get_weather` tool, which ends the first request.

After the tool runner executes `get_weather`, it sends a second request with the result. That request's server span holds a single `anthropic.model_request`, where the model gives the final answer.